**The five subcommands of `/commercial-legal:matter-workspace`, compared**

Anthropic's claude-for-legal GitHub repository includes a commercial-legal plugin whose `matter-workspace` skill manages matter workspaces, each holding the context of a single client or engagement. The skill is invoked as `/commercial-legal:matter-workspace`, and its argument pattern is:

```
<new | list | switch | close | none> [slug]
```

The first token of `$ARGUMENTS` decides which action runs. A slug is the short name that identifies a matter.

| Subcommand | What it does |
|---|---|
| `new <slug>` | Creates a workspace, runs a short intake and writes `matter.md` |
| `list` | Prints a table of matters with their status and marks the active one |
| `switch <slug>` | Makes the named matter the active one |
| `close <slug>` | Archives the named matter |
| `none` | Detaches from any active matter so that work happens at practice level only |

`switch` and `none` work on the same line of text. The `Active matter:` line under `## Matter workspaces` in the practice-level `CLAUDE.md` is the single source of truth for which matter is active, and no separate state file exists. `switch` edits that line, while `none` sets it to `none — practice-level context only`.

`close` acts on the folder instead. It moves `matters/<slug>/` to `matters/_archived/<slug>/` and logs the close date in the matter's `history.md`. Nothing is deleted, so an archived matter stays readable for retention and conflicts purposes. The difference from `none` follows: `none` changes the active-matter line, whereas `close` takes a matter out of the active set.